Odile, a translator, added a glossary plugin herself and is tired of approving the same term lookup in every new conversation.

In the Claude tab of Claude Desktop on 3P, she can click **Allow for all tasks** on the approval prompt. It works for a tool of a remote MCP (Model Context Protocol) server in any plugin, including one that her organization didn't provide. Claude then uses the tool without asking in later sessions and conversations that are in **Manual**. In **Auto**, the safety classifier keeps reviewing each call.

The approval is saved on her device and is narrow: it covers that tool, of that plugin's server, at that address. To withdraw it, she opens the plugin's page under **Plugins**. Administrator settings take precedence, so her organization can hide the option or stop Claude from using saved approvals.